Claude should be told in words what went wrong with a tool, for example "The export timed out". The Claude Messages API enforces this for results marked `status: "failed"` or `is_error: true`. Omitting the explanation, or sending it empty, gives the 400 error ``content cannot be empty if `is_error` is true``. Including a block that isn't text, such as an image, gives a different 400 error: ``all content must be type `text` if `is_error` is true``.